A recipe assistant shows Claude's words to the cook and also runs a pantry lookup whenever Claude requests one. Its Go developer sees both kinds of content in the same reply list, all with one Go type, and needs a clean way to tell them apart.

In the Anthropic Go SDK, each element of `resp.Content` is a `ContentBlockUnion`, a flattened struct that stands for every kind of content block. Calling `block.AsAny()` returns the actual variant, which Go can then test by type. A type assertion suits a single kind, such as printing text:

```go
for _, block := range resp.Content {
    if text, ok := block.AsAny().(anthropic.TextBlock); ok {
        fmt.Println(text.Text)
    }
}
```

A type switch works for picking out tool calls, which arrive as `anthropic.ToolUseBlock`:

```go
for _, block := range resp.Content {
    switch variant := block.AsAny().(type) {
    case anthropic.ToolUseBlock:
        fmt.Println(variant.JSON.Input.Raw())
    }
}
```

Here `variant.JSON.Input.Raw()` gives the pantry lookup's input as raw JSON.